**Q: If the Verification Portal lets me submit an EFS application, that means our organization qualifies, right? We have HIPAA readiness enabled, but I figure the form would stop me if that mattered.**

Don't rely on the form for that. The Verification Portal, Anthropic's site for applying to programs, can accept an application even from an organization that is unable to use what it applied for. Reviewing the limits before you apply is your job.

In your case the setting does matter: an organization with HIPAA readiness turned on can't get Enterprise Frontier Safeguards (EFS, in beta). The portal is the application route for Claude Platform, Claude Platform on AWS, and Claude Models on Google Cloud (Anthropic managed).